**I'd like to watch my agent's context grow turn by turn and see how much is cached. Is there something in the Claude Cookbook for that?**

The Python notebook "Cost Optimization on the Claude API" defines a helper for it:

```python
def context_bar(label, seen, prev=None, cache_w=None, cache_r=None, *, full=180_000, width=44):
```

Each call prints one line with a solid bar for `seen`, the number of tokens the model saw on that turn. The bar is scaled against `full`, 180,000 tokens by default, and capped at `width`, 44 characters by default. Pass the previous turn's count as `prev` to show the turn-over-turn delta. The `cache_w` and `cache_r` arguments log how much of the turn was a prompt cache write versus a cache read. A companion function, `context_header(width=44)`, prints the matching column labels.